Keeping Amazon Bedrock requests inside one geography depends on the prefix of the model ID: the application must use the prefix for that geography. A prefix that works with the current model is not guaranteed to work with Claude Opus 5.6, which makes the model's accepted prefixes something to confirm ahead of a migration. Worldwide routing by AWS is what the `global` prefix permits, as in `global.anthropic.claude-opus-5-6`.